**Coming from prompt engineering, I trim everything to fit the context window. Should I keep the material bundled in an Agent Skill small for the same reason?**

That habit doesn't need to carry over to bundled files. There is no practical limit on the content a Skill can bundle, because a file consumes no context until Claude accesses it. You can include comprehensive API documentation, large datasets or extensive examples, and whatever goes unused carries no context penalty. Context is spent at specific points: about 100 tokens per Skill for the `name` and `description` at startup, under 5k tokens for the `SKILL.md` body when triggered, and the contents of any reference file Claude actually reads.